**Claude Agent SDK: working folder and default file access**

The Claude Agent SDK, for Python or TypeScript, can be run from any folder. By default it has access to the files in that directory and in its subdirectories. The quickstart creates a fresh folder for its example agent:

```bash
mkdir my-agent
cd my-agent
```

Run from `my-agent`, the SDK can by default reach the files in `my-agent` and everything nested below it.